**`.run()` or `.handle_item()`? Not sure which `EnvironmentWorker` method my self-hosted Claude Managed Agents process should call.**

Ask who claims the work. `EnvironmentWorker` is the SDK class that wraps the poll, dispatch and tool-execute loop for a self-hosted environment, and its two entry points split on that question.

Call `.run()` when this process should be always on. It keeps polling Anthropic's work queue and servicing work until it is cancelled.

Call `.handle_item()` when a work item has already been claimed and this process only has to service that one item. It does no polling at all. A container started by `ant beta:worker poll --on-work` is such a case. Depending on the SDK's naming style, the method is spelled `.handle_item()`, `.handleItem()` or `.HandleItem()`.